**Stopping Claude Desktop from reconnecting to a machine about to be deleted**

To keep Claude Desktop from connecting by itself to a remote machine that is going away, a user starts with sessions: any whose details panel lists that host get archived and stay that way. Next comes the `sshHostCommands` entry that made the machine. When the machine is the newest from that entry, the user replaces it with another or removes the entry. Leftover SSH connections are then deleted in Desktop, or their saved-connection entries are taken out of `sshConfigs`. Quitting and reopening Desktop finishes the job by closing the connection, and deletion follows.